Before heading into an afternoon of release planning, Gustavo pushes a last change for review. He wants the test outcome recorded in Slack, but he wants to be pulled away only when something has gone wrong.

Claude Tag can follow a pull request through CI by subscribing to it and posting when CI status changes. The wording of the prompt controls when Gustavo is interrupted. In a channel with a code connection such as GitHub, he posts:

```text
@Claude watch PR #482 in acme/data-pipeline. When CI finishes, post the result here, and tag me if anything failed.
```

The clause "tag me if anything failed" acts as the filter. Green runs land quietly in the thread, where he can read them later, and only a failure interrupts him. The same prompt applies to a pull request that Claude opened or one that a person opened.